The Claude for Government audit log records every administrative action. Anthropic describes it as tamper-evident and hash-chained, and organization administrators can review it directly in the product. A further control applies to Anthropic itself: sensitive operations on Anthropic's side require two-person approval. Both measures appeared in the company's July 7, 2026 announcement under "Oversight by design."